Imagine that an organization skill called `account-research` already exists in a Claude Enterprise organization, and a new version of a library marketplace plugin adds a skill under that name. The Plugins API rejects the create-version request over the collision. It is resolved once the plugin's skill is renamed or the organization skill is removed in claude.ai. The error that reports it is `409 skill_name_taken`.